**What exactly would we lose for background compaction by routing through Google Cloud or Anthropic-hosted Foundry rather than calling the Claude API?**

In model terms, one entry: Claude Mythos Preview. That model supports background compaction (beta), where a summary is produced while the conversation carries on, only on the Claude API. No other platform lists it. Set Mythos Preview aside and the lists match: Claude Models on Google Cloud (Google managed) and Microsoft Foundry (hosted on Anthropic) each carry the other 17 of the Claude API's 18 models. Check which Foundry hosting you have, though. Microsoft Foundry (hosted on Azure) has a separate, much shorter list of 7 models.